After a city marathon changed organizers, the volunteer-scheduling app's developer found an uploaded set of shift-assignment instructions that no agent would ever need again. He wants the whole entry removed, not just one of its revisions.

The uploaded set is a custom skill, which Claude Managed Agents agents reference by ID, and Claude Platform's Skills API manages it. Removing the skill itself is the Delete Skill operation, whose path holds the skill ID and nothing else:

```
DELETE /v1/skills/{id}
```

For a skill with the ID `skill_abc123`, the request is `DELETE /v1/skills/skill_abc123`. No version appears in it. A path that continues with `/versions/{version}` belongs to Delete Version, which removes one version of a skill and is the wrong call for this job. Before deleting, he can check that he has the right ID by fetching the skill with `GET /v1/skills/{id}`.